**How to turn a repetitive browser chore into a scheduled shortcut in Claude in Chrome**

Claude in Chrome is a browser extension for Google Chrome that lets Claude read, click, and navigate websites alongside you. It is available on Pro, Max, Ultra, Team, and Enterprise plans. The extension has safety classifiers but is still risky, because Claude interacts with websites on your behalf.

A chore that follows the same pattern each time can be taught by demonstration: you record the steps yourself, and Claude learns to repeat them. Recording exists only in the classic side panel, which is the previous version of the panel. It isn't available when the side panel runs as a Claude Cowork session. To get back to classic, open the side panel, click the three dots in the upper right corner, and select "Switch back to classic."

Record the workflow:

1. Click the record icon in the extension panel.
2. Perform the steps you want Claude to learn.
3. Stop recording when you are finished.
4. Save the workflow as a shortcut for future use.

A shortcut is a saved set of instructions that you can reuse. A prompt that works well can be saved as one too. To run a shortcut, type "/" in the chat and select it, which applies the same instructions instantly. Edits and deletions happen through the extension settings.

Finally, put the shortcut on a schedule so that it runs automatically. Click the clock icon in the upper right corner of the extension panel. Recurring browser tasks can run daily, weekly, monthly, or annually, and Claude handles them from there after you set the schedule once.